**Turning API failures into readable messages in an MCP server**

A 404 status becomes "Error: Resource not found. Please check the ID is correct.", 403 becomes a permission denied message, 429 a rate limit exceeded message, and the `ECONNABORTED` error code becomes "Error: Request timed out. Please try again." The function doing this is `handleApiError`. Its companion, the generic `makeApiRequest<T>`, calls axios with JSON headers and a 30000 ms timeout. Both helpers, along with the constant `CHARACTER_LIMIT` set to 25000, appear in the complete example of Anthropic's mcp-builder Node/TypeScript guide for projects already using v1 of `@modelcontextprotocol/sdk`.